Learners in the Claude Academy course "Building with the Claude API" keep their own account selected when they create the API key for the course. That choice applies to the Linked account field, found in the Claude Console's Create key dialog alongside Name, Expires, and Scope whenever the user's organization and role make those fields visible.